A debate-practice app alternates between Claude Sonnet 5.5 for argument analysis and Claude Haiku 5.5 for quick follow-ups. Its developer notices that handoffs in one direction keep the thread of reasoning and handoffs in the other do not.

The asymmetry comes from the model check, which asks whether the current model reads thinking blocks (stored reasoning) from the model that produced them. Claude Sonnet 5.5 reads Claude Haiku 5.5's blocks on every platform that offers both. Claude Haiku 5.5 does not read Claude Sonnet 5.5's. Routing a turn down therefore returns 200 with those blocks left out, each reported when the beta header is on:

```
{"type": "thinking_dropped", "reason": "model_binding_mismatch", "path": ...}
```

The `messages` array is never edited, so the blocks stay in the app's history. Follow-ups that depend on Claude Sonnet 5.5's analysis should stay off Claude Haiku 5.5.